Anthropic-hosted Microsoft Foundry is the Foundry option that lists Claude Opus 5.6, Claude Fable 5.2, 5.1 and 5, and Claude Mythos 5.2, 5.1 and 5 for the browser and computer use SDK toolsets. These beta Python and TypeScript classes let Claude operate webpages or a desktop through the Messages API. Foundry hosted on Azure lists none of those seven models, so a Foundry application that depends on any of them should use the hosted on Anthropic form.